**Quick exit pattern**

The quick exit pattern is a check placed at the start of a Claude Code plugin hook that reads a `.claude/plugin-name.local.md` settings file. Before any parsing, the hook tests whether the file exists and leaves with status 0 if it does not. The plugin-dev plugin-settings reference, which finds this check in both multi-agent-swarm and ralph-loop, gives two reasons: it avoids errors when the plugin isn't configured, and it performs fast.

```bash
if [[ ! -f "$STATE_FILE" ]]; then
  exit 0  # Not active
fi
```